**Q: I think I've found a security hole in Claude Code. Who actually handles that kind of report at Anthropic?**

Security vulnerability reports go through HackerOne. Anthropic manages its security program on HackerOne, and that program is the channel named for reporting vulnerabilities in Claude Code. You reach it through Anthropic's HackerOne submission form, where you file the report:

https://hackerone.com/4f1f16ba-10d3-4d09-9ecc-c721aad90f24/embedded_submissions/new

Two other Anthropic sites come up in the same context, and they serve a different purpose. The Anthropic Trust Center (https://trust.anthropic.com) and the Transparency Hub (https://www.anthropic.com/transparency) are where you read more about trust and safety. For a vulnerability that you want Anthropic to know about, the route is HackerOne.